Once an M5Stack Cardputer-Adv has been provisioned with the `m5-onboard` skill, the remaining work is changing and extending its MicroPython apps: Claude Buddy, Snake and Hello. Anthropic's cwc-makers plugin, found in the `claude-plugins-official` repository on GitHub, has a separate skill for that later stage of iterating on the app bundle. That skill is named `cardputer-buddy`, and it is intended for a device that is already provisioned.